When Claude has created a file and a Rust program needs its own copy on disk, the work takes two awaited steps: retrieve the file from the Files API by ID, then write it to a chosen location. The Anthropic Rust SDK names the first step `download`, called on `client.files()`, and the second `save_to`.

```rust
client.files()
    .download(file_id).await?
    .save_to(path).await?;
```